**Q: My MCP tool descriptions are throwaway one-liners. They're only notes for other developers, so can I skip them when testing?**

Don't skip them, because Claude is their reader. Claude decides which MCP tool to call by reading each tool's name and description, so they determine which tool gets used for a request. When you test in the MCP Inspector, start with the list of tools, shown in the Tools tab in the browser or printed on the command line. Once connected to Claude Code, Claude chooses from that same list. Check two things: that every tool you wrote shows up, and that each description says clearly what its tool does. On a room booking server, that means finding both `find_available_rooms` and `book_room` and reading each description as Claude would.